An online tutoring company runs several video classes at once, each in its own session. Diego, a freelance developer, wants a Linux bot sitting in the maths class to send an instruction to another bot in the chemistry class. He sends it through the Zoom Video SDK's command channel, the feature for sending and receiving commands, and nothing arrives.

According to the Zoom plugin's video-sdk/linux skill in anthropics/knowledge-work-plugins, the command channel is session-scoped. It does not span different sessions, so both the sender and the receiver must be in the same session. Diego's two bots have joined separate sessions, which is why the command never reaches the second one. To use the channel, he needs both participants joined to one session. The skill's page on the feature is `examples/command-channel.md`.